**Current strengths of generative AI**

Generative AI, the kind of AI that creates new content and includes large language models like Claude, currently has several notable strengths. Versatility is one: the same system can be applied across many tasks. Conversational flow is another. A third is the ability to connect to external tools. These strengths sit alongside current limits, such as knowledge cutoffs and hallucinations, so both belong in any decision about what to hand over.